**Q: Empty body for a required Zoom SDK callback: allowed? I assume yes, as long as the method exists.**

Yes. A pure virtual method (one marked `= 0` in the SDK header) must be implemented, but the Zoom plugin's Windows Meeting SDK guide says an empty stub is fine when you don't need its functionality. It gives two examples. `AuthServiceEventListener::onLogout()` never fires when the app isn't using user login, and `onAICompanionActiveChangeNotice` can stay empty when AI Companion status doesn't matter to the app.

```cpp
void AuthServiceEventListener::onLogout() {
    // We're not using user login, so this never fires
    // Empty implementation is fine
}

void MeetingServiceEventListener::onAICompanionActiveChangeNotice(bool bActive) {
    // We don't care about AI Companion status
    // Empty implementation is fine
}
```